**Code review: handling the reply from Delete External Storage**

A pull request adds a shell script that calls the Claude API's beta Delete External Storage endpoint and saves the response body to `response.json`. The lines under review handle that body:

```bash
if [ "$STATUS" = "200" ]; then
  jq -r '.id' response.json
else
  echo "Delete failed, nothing changed"
fi
```

**Comment 1: the field.** On HTTP 200 the body is a `BetaDeletedExternalStorage` object such as `{"id": "estrg_01SDCCSbTxrXDpWc1phhtcfK", "external_storage_id": "estrg_01SDCCSbTxrXDpWc1phhtcfK", "type": "external_storage_deleted"}`. The script reads `id`, which is deprecated. Switch to `external_storage_id`. The output won't change, because `id` always has the same value. The third field, `type`, is always `"external_storage_deleted"`.

**Comment 2: the error branch drops the cause.** This endpoint reports its specific error codes in `error.details.error_code`, so the script should print that value. It can also return the Claude API's general HTTP errors, so print the status as well.

**Comment 3: the wording is unsafe.** "Nothing changed" may be false. For storage in the `draining` state, a 400 can mean that this delete started a removal that can't be undone. The operator should get the storage, check `status.removal_started`, and, if it is true, delete again later to finish.

Suggested revision:

```bash
if [ "$STATUS" = "200" ]; then
  jq -r '.external_storage_id' response.json
else
  echo "HTTP $STATUS"
  jq -r '.error.details.error_code' response.json
fi
```